`client.beta.organization.claude_tag.bundles.targets.create` in the Python SDK attaches a Bundle, a named set of access for Claude, to a Slack channel when the `target` has type `slack_channel`. The first argument is the Bundle's `capp_` ID. The `slack_channel_id` value is the channel's `slch_` ID from the Claude Tag API, which differs from Slack's own ID. The API is in beta and limited to Claude Enterprise organizations.

```python
client = anthropic.Anthropic()

target = client.beta.organization.claude_tag.bundles.targets.create(
    "capp_011CZkZjLP1cWxj5EtMmdgbq",
    target={
        "type": "slack_channel",
        "slack_channel_id": "slch_011CZkZmRt4vNq8sHbYw2KdX",
    },
)
print(target.id)
```